How does a developer know that a login round trip really succeeded, and didn't merely redirect without an error? The author of a desktop astronomy logbook asks this after wiring up Claude accounts for the first time.

For Sign in with Claude, which is a beta service, the test is to sign in as one of the OAuth app's test users, the only people admitted while a new app is in testing. As the app's creator, she already is one. She then checks two things. First, Claude's approval page, the screen where a user approves the sign-in, should show her app's name. Second, the token response that her code receives should include an `id_token`. With both in place, she can move on to publishing the logbook's app for review.